# Anatomy of a Claude Managed Agents stream loop, line by line (TypeScript)

The skeleton below has no tool handling yet. It shows only how a streaming loop over a Claude Managed Agents session starts and how it stops.

```typescript
// (1)
const stream = await client.beta.sessions.events.stream(session.id);
// (2)
await client.beta.sessions.events.send(session.id, {
  events: [{ type: "user.message", content: [{ type: "text", text: "Run the tests." }] }],
});

// (3)
loop: for await (const event of stream) {
  switch (event.type) {
    case "session.status_idle":
      // (4)
      if (event.stop_reason.type !== "requires_action") {
        break loop;
      }
      break;
  }
}
```

**(1) Choosing the stream.** The SDK's beta namespace has two readers for session events. `stream` delivers them live and is consumed with `for await`. The alternative, `client.beta.sessions.events.list(session.id)`, is for polling.

**(2) Sending second.** For this basic loop, the stream is open before the `user.message` goes out, so these two statements must keep their order.

**(3) The label.** The body is a `switch` nested in the `for await`. A bare `break` there leaves only the `switch`, so the loop is named `loop` to give the exit statement a target.

**(4) The exit test.** Going idle isn't enough to end the turn. A stop reason of type `"requires_action"` means that the session is waiting on the client, so the plain `break` runs and the next event is read. With any other stop reason, `break loop;` ends the iteration.

A stream can also fail, or close with no error before the turn is over. The skeleton doesn't reconnect, and a client should do so until it has read the status that ends the turn.